The path `/v1/organizations/external_storage`, called with `GET`, returns registered buckets through Claude's Admin API. A platform using Enterprise Frontier Safeguards (EFS) with customer-held buckets sends this request, with an Admin API credential, to see what a customer has registered. The path reflects the API's terminology, since the Admin API refers to these buckets as External Storage.

```
GET /v1/organizations/external_storage
```